**Q: Curious how this works behind the scenes: once my Messages API call finishes, does Anthropic hang on to what the advisor model wrote?**

No. With the advisor tool (beta), where an executor model consults a more capable advisor model mid-generation, the advisor's output comes back to you inside the API response, and nothing is stored server-side after that response is returned.

The tool's zero data retention status is "Eligible (restrictions apply to Covered Models)". The part in parentheses matters. Covered Models, Claude Opus 5.6 being one example, require 30-day data retention unless your organization qualifies to use them with zero data retention, and that requirement holds when such a model is the advisor too. These terms apply to `/v1/messages` with the `advisor` tool.